A web developer on Linux asks Claude Code to start a local server with one shell command and then check it with a second. The second command can't connect, and she wonders whether her server crashed.

The sandbox explains it. On Linux, a server is reachable only from the command that started it, and Claude Code 2.1.326 improved Claude's sandbox instructions on Linux to explain this. A separate command failing to reach the server fits that rule.

Two related Bash changes arrived in 2.1.326. Bash permission checks were improved: some commands now ask first, or are refused where no one can answer. Bash sandbox protections were also improved on macOS, Linux and WSL. After updating, she may see a prompt before some commands, and the same commands may be refused in runs where nobody is there to respond.